Yesterday the log held 40 entries and today it reports 52, so a developer at a survey tool concludes that nothing was removed. Growth alone doesn't show that the first 40 are intact.

To prove the Access Transparency transparency log (beta, Compliance API) is append-only, compare the new checkpoint with the one you saved. A checkpoint is a signed commitment giving the log's tree size and Merkle root hash.

| New tree size | Action |
| --- | --- |
| Smaller than saved | Fail |
| Equal | The root hashes must match |
| Larger | Verify the RFC 9162 consistency proof from the saved size and root hash to the new size and root hash |

Going from 40 to 52 is the third case. The survey tool needs the size and root hash it saved at 40, and must verify the proof up to the new checkpoint.